**Deeply nested references in Agent Skills**

Deeply nested references occur when an Agent Skill's main file, `SKILL.md`, links to a file that in turn links to another. They are a pitfall because Claude might only partially read a file reached through another referenced file. It might preview the content with a command such as `head -100` and end up with incomplete information. The following chain is too deep:

```markdown
# SKILL.md
See [advanced.md](advanced.md)...

# advanced.md
See [details.md](details.md)...

# details.md
Here's the actual information...
```